Rafael administers a Team plan at a design agency. He has tuned a cloud setup for himself in Claude Code on the web, and colleagues keep asking him to describe it so they can rebuild the same thing by hand.

He can share it instead. With the Claude Code 2.1.277 release (September 18, 2026), admins gained the ability to share a personal environment with the organization. The same release divided the environment picker in Claude Code on the web into two sections, Personal and Organization, on Team and Enterprise plans, so that each person can tell the two kinds apart when choosing.

Sharing was reported as an admin ability, which Rafael has. Once he shares his personal environment with the organization, he can stop writing out rebuild instructions for each colleague.